**Bright Data plugin: MCP tools**

The Bright Data plugin for Claude Code gives access to 60+ MCP tools. Its Claude marketplace listing describes them as tools "for advanced browser automation and data collection". Access to this tool suite is one of the areas that the plugin's skills cover, next to web scraping, search, structured data feeds and a guided builder for creating scrapers.